**Test connection** is the in-app button that probes an Amazon Bedrock setup in Claude Desktop on 3P. With in-app AWS sign-in, it first completes the AWS sign-in if that is still needed. It then sends a short test request, through the app's Claude Code runtime, to a model taken from the **Models** list. That list must contain at least one model beforehand, because this credential type has no automatic model discovery. Named-profile mode, which uses an AWS CLI profile, works the same way.